**Q: Web search support for a Claude model: which field?**

Read `capabilities.server_tools.web_search.supported` in the response from the Get a Model endpoint of the Claude Models API, `GET /v1/models/{model_id}`. In the endpoint's example response, which describes `claude-opus-5-5`, the `server_tools` object has an overall `supported` flag plus two entries, `code_execution` and `web_search`, each carrying its own `supported` flag:

```json
"server_tools": {
  "code_execution": { "supported": true },
  "supported": true,
  "web_search": { "supported": true }
}
```

The name `code_execution` appears twice in that example: once inside `server_tools`, and once as a key directly under `capabilities`.